Leila, an epidemiologist without administrator rights on her Fedora machine, runs `claude-science serve` and gets `Sandbox unavailable: socat is required for Linux sandbox networking`, although typing `socat` works in her shell.

The Claude Science desktop app (closed; Claude Science is now in Claude) needs socat in a system folder and doesn't search PATH for it. The complete fix is the distribution's package command, which takes administrator access:

```bash
sudo dnf install -y curl bubblewrap socat
```

Leila can approve a copy of her own so that Claude Science starts, but that solves only the startup. Until socat is in a system folder, code that Claude runs has no network access, and environment setup fails with `Package downloads are being blocked by network policy`. She should therefore ask her system administrator to install it.